Each weekly memory cleanup gives Dmitri a fresh store ID, and he is tired of editing his agent's configuration to point at it. He wants the result to land in the store he already uses.

His cleanup is a dream, the Claude API job started by `POST /v1/dreams` (beta, `anthropic-beta: dreaming-2026-04-21`; research preview) that reorganizes a memory store from past sessions. Setting `output_behavior` to `update_existing` writes the result into the input store instead of a new one:

```json
"output_behavior": {"type": "update_existing", "memory_store_id": "memstore_..."}
```

The `memory_store_id` must be the same store named in the `memory_store` entry of `inputs`. Two errors are specific to this mode. The request returns a 403 error if the credential isn't allowed to write memory stores. It returns a 409 error while another `update_existing` dream on that store hasn't fully stopped.